**Q: I added one deny rule for a single site and now every fetch fails, on all sites. We proxy Web Fetch through our own MCP tool. What's going on?**

Your tool probably isn't reporting the page's final address. In Claude Desktop on third-party (3P), you can route Web Fetch through your own MCP server with `replacesBuiltinTools`, and Claude Code permission rules for `WebFetch` still apply. When a deny or ask rule names a site, as this one does, there is an extra requirement:

```
WebFetch(domain:example.com)
```

With such a rule in place, every fetch fails unless your tool returns the page's final address as `destination_url` in its structured content. The failure isn't limited to the site in the rule. Update the tool so that it returns `destination_url` in addition to the page's text.